# How to become a Member of the MCP project

The Model Context Protocol (MCP) project has a contributor ladder. Member is the role for established, active contributors, and it grants GitHub organization membership and triage rights.

**Line up sponsors first.** You can put your own name forward or let a sponsor do it, but a self-nomination does not waive sponsorship. For Member, you need either:

- two Members or Maintainers who belong to different organizations, or
- one Core Maintainer or Lead Maintainer.

**Then follow the advancement process.**

1. Open an issue in the specification repository, `github.com/modelcontextprotocol/modelcontextprotocol`, with the nomination template. Either you or a sponsor can open it. Link the contributions that show you meet the role's requirements.
2. Wait for your sponsors to confirm their support in the issue thread.
3. Let the community comment period run for 7 days.
4. Watch for the decision, which the approving body records in the thread. A Member nomination is approved when existing Members raise no objection within 7 days.
5. Complete onboarding. Your access is provisioned through the access repository, `github.com/modelcontextprotocol/access`.

The same five steps apply to other roles on the ladder, with different sponsors and approvers.

**What opens up next.** Member status is the ladder role that WG Lead (the lead of a working group) and IG Facilitator (the facilitator of an interest group) require. You do not have to be a Maintainer for either, and the time you spend in one of these roles counts toward advancement to Maintainer. Each of the two roles also has its own requirements and sponsorship rules.